A finance director at a drug developer notices that every AI request arrives attached to a single study, and that leadership leaves the topic to IT. She wants to know how far that is from a mature setup.

Two dimensions of the Life Sciences AI Adoption Index, the self-assessment in Anthropic's Enterprise AI Transformation Guide for Life Sciences, describe her company.

For executive commitment, AI viewed as an IT or informatics project scores 1–2. C-suite interest amid competing R&D priorities scores 3–4. A CEO championing AI across drug development with a multi-year commitment scores 5–6.

For budget and resources, project-based funding tied to individual studies scores 1–2. An established annual AI budget with a dedicated informatics team scores 3–4. Secured multi-year investment, with AI embedded in portfolio planning, scores 5–6.

Her company sits at the lowest level, Building foundation, on both.